**A shared client adds a header that the new toolset refuses**

A usability-testing product has Claude click through a customer's app and write findings into a custom report tool. All of the company's Python services share one client wrapper, which attaches the `fine-grained-tool-streaming-2025-05-14` beta header to every call. Once this service moves to Claude Sonnet 5.6 and the `computer_toolset_20260801` computer use toolset, its requests fail with a 400 error.

That header and the toolset can't be sent together. The header has to come off these requests, and a per-tool setting takes its place: `eager_input_streaming: true`, added to each user-defined tool that needs it. With `report_tool` holding the app's existing tool definition:

```python
report_tool = {**report_tool, "eager_input_streaming": True}
```

The setting is meant for tools that the developer defines, and only for those that need it.